A team lead notices that Claude Code sessions in his staging environment no longer follow the access policy they had last week. He asks around in chat whether someone detached something, and nobody remembers.

That policy came from a Claude Code agent proxy profile, a named bundle of access policy that administrators bind to parts of the organization. Detaching it is recorded in the Compliance API feed as `ccr_agent_proxy_profile_unbound`, which means the profile was unbound from a scope and its policy was removed from Claude Code sessions in that scope.

```
GET /v1/compliance/activities?activity_types[]=ccr_agent_proxy_profile_unbound
```

Each result carries `profile_id` (for example "capp_01HX..."), `scope_id` for the scope it was unbound from, and `scope_kind`, which is one of "organization", "environment", "account" or "agent". He looks for `scope_kind` equal to "environment" and a `scope_id` that matches staging.